Claude's file creation feature runs on a private computer environment that Anthropic has given Claude access to. In that environment Claude can write code and run programs, which is how it produces the files and analyses that a user needs. Anthropic described the mechanism on September 9, 2025 under the heading "How it works: Claude's computer".